**`ZoomVideoSDKVideoAspect_*` options**

The `ZoomVideoSDKVideoAspect_*` values set how video fits a window when the Canvas API of the Zoom Video SDK for Windows renders it. There are four:

- `ZoomVideoSDKVideoAspect_Original` uses letterbox or pillarbox and does not crop.
- `ZoomVideoSDKVideoAspect_FullFilled` fills the window and may crop edges.
- `ZoomVideoSDKVideoAspect_PanAndScan` applies a smart crop to fill the window.
- `ZoomVideoSDKVideoAspect_LetterBox` shows the full video with black bars.

One of them is passed as the second argument of `subscribeWithView(hwnd, aspect, resolution)`.